**Image formats the Anthropic Messages API takes**

JPEG, PNG, GIF and WebP are the four image formats that the Anthropic Messages API accepts, identified by the media types `image/jpeg`, `image/png`, `image/gif` and `image/webp`. In the `@anthropic-ai/sdk` package for TypeScript, the media type can be referenced like this:

```typescript
type ImageMediaType = Anthropic.Base64ImageSource["media_type"];
```

The TypeScript tutorial for building a Model Context Protocol (MCP) client checks its list of the four strings with `satisfies ImageMediaType[]` and stores them in a `Set<string>` called `SUPPORTED_IMAGE_TYPES`.